`zoomSdk.getSupportedJsApis()` is the Zoom Apps SDK call for checking API availability at runtime. Its result contains `supportedApis`, a list that an app tests with `includes` before it uses a given API. The Zoom plugin's zoom-apps-sdk migration guide says to always make this check, because not every API is available in every Zoom client version.

```javascript
const { supportedApis } = await zoomSdk.getSupportedJsApis();

// Check before using an API
if (supportedApis.includes('authorize')) {
  await zoomSdk.authorize({...});
}
```